**Worked example: matching two team requests to Claude Marketplace listings**

Suppose a procurement lead at an enterprise that has committed spend with Anthropic receives two requests. The engineering team wants a development infrastructure product, and the operations team wants a productivity product. The lead works from Anthropic's Claude changelog entry of November 4, 2026.

**Step 1: Pick the place to look.** Claude Marketplace is where teams go to find partner tools and services that help them get more from Claude, so both requests start there.

**Step 2: Match the engineering request.** For development infrastructure, the new listings that Anthropic named on November 4, 2026 were Datadog and Netlify. The lead passes both names to engineering.

**Step 3: Match the operations request.** Under productivity, the announcement named four new listings: Asana, Glean, monday, and Zoom. Operations receives those four as candidates.

**Step 4: Work out the funding.** Suppose engineering chooses Netlify and operations chooses Asana. Anthropic's statement on payment reads: "Eligible enterprise customers can apply a portion of their committed Anthropic spend toward these solutions." That sentence sets two limits. The option is open to eligible enterprise customers, so the lead has to establish that the company qualifies. It also covers only a portion of the commitment, so the lead needs to learn how much can be applied before budgeting for the two products.

**Result.** The lead ends with six named candidates across two kinds of work, two selections, and two points to confirm: eligibility and the size of the portion.